A comic-shop chain's reading-list service throws a schema error from inside the Java client, even though the team has seen the Claude API accept a schema of the same shape. The build file shows a Claude Java SDK version nobody has touched in a long while.

An outdated SDK may be the cause. For structured outputs (JSON replies that fit a schema), the Java SDK validates the schema locally before any request is sent, and an old version might reject something that the API's remote validation accepts. For compatibility issues like this, the local check can be disabled. Import the option and pass it as the second argument to `outputConfig` on the request builder:

```java
import com.anthropic.core.JsonSchemaLocalValidation;
```

```java
.outputConfig(BookList.class, JsonSchemaLocalValidation.NO)
```

Here `BookList` is the class that defines the schema. The API still validates the schema once it receives the request.